**`AUTHRET_NETWORKISSUE` (code 5): troubleshooting**

`AUTHRET_NETWORKISSUE`, code 5, is the network-problem result of Zoom Windows SDK authentication. For this code or for a timeout, the Zoom plugin's Windows authentication guide proposes five checks. Confirm the internet connection works. Verify that zoom.us can be reached from a browser. Review Windows Firewall settings. Consider that proxy configuration may be needed if the machine is behind a corporate proxy. Temporarily disable antivirus software as a test.